**Server tools, the MCP connector and a limit on user text**

Server tools, the MCP connector, and programmatic tool calling all restrict what an application can send in a Claude Messages API conversation that uses async tools. For as long as a server tool call, an MCP connector call, or a run of Claude's code is unfinished, the `user` message can contain `tool_result` blocks and nothing else. Text from the user stays with the application until Claude returns a response in which none of those three kinds of work is left unfinished.